`yIndex` and `uvIndex` are the two offsets that `convertYUV420ToRGB` computes for each pixel (x, y) in the Zoom plugin's SDK wrappers guide (anthropics/knowledge-work-plugins). The first selects the luma (Y) sample, and the second selects the chroma samples from both the U and V planes. U and V each lose 128 before the colour conversion.

```cpp
int yIndex = y * width + x;
int uvIndex = (y / 2) * (width / 2) + (x / 2);

int Y = yPlane[yIndex];
int U = uPlane[uvIndex] - 128;
int V = vPlane[uvIndex] - 128;
```